A two-person marketing team at a startup has eight suggested improvements and time for perhaps three. The founder asks which to tackle first.

The `performance-report` skill in Anthropic's Marketing plugin (knowledge-work-plugins repository) prioritizes recommendations in a 2x2 matrix, a grid that crosses impact with effort:

| | Low Effort | High Effort |
|---|---|---|
| **High Impact** | Do first | Plan for next sprint |
| **Low Impact** | Do if time allows | Deprioritize |

Items with high impact and low effort are marked "Do first". High-impact items that take high effort are marked "Plan for next sprint". Low-impact, low-effort items get "Do if time allows", and low-impact, high-effort items get "Deprioritize". The team can fill its three slots starting from the "Do first" cell.